A customer support analyst has been told to review engagements, transcripts and survey results from ZVA, the name under which these records appear in Zoom's API list. She asks her integration developer which permission unlocks them.

They fall under `zva_report:read:admin`, one of Zoom's classic OAuth scopes, the named permissions that an app requests. The Zoom plugin in the anthropics/knowledge-work-plugins repository documents it in the Report category of its classic scopes reference with the description "View zva engagements". Five APIs are associated with the scope:

- Get ZVA transcripts
- Get ZVA variable details
- Get ZVA query details
- Get ZVA Surveys
- Get ZVA engagements

None of these five is listed under the broader `report:read:admin` scope, so the developer requests `zva_report:read:admin` by name for this work.